To read a Claude Tag Bundle from a Terraform configuration, supply the Bundle's identifier to a data source from Anthropic's provider. A Bundle is the named set of access that Claude can use in a Slack channel or workspace. The provider's only official source address is `anthropics/anthropic`, and it is beta pre-release software. The data source that performs the lookup is called `anthropic_beta_claude_tag_bundle`.

```hcl
data "anthropic_beta_claude_tag_bundle" "example" {
  bundle_id = "capp_..."
}
```